**More actions** (⋯) on the **Risk detection** page is the way to the agent selection in self-hosted Claude Managed Agents. Risk detection is the feature that checks agents' recent sessions for risks, and it covers the agents that were chosen for it. Click **More actions** and then **Select agents** to change which ones are reviewed.